The Text Editor Tool, Claude's built-in tool for viewing and editing files, comes in versions, and the version supplied must match the Claude model being called. `text_editor_20250728` belongs with Claude 4 and later models. `text_editor_20250124` belongs with earlier Claude models. In Python, an application sets one of these two values:

```python
# For Claude 4 and later models
text_editor = "text_editor_20250728"

# For earlier Claude models
text_editor = "text_editor_20250124"
```